Interleaved thinking, in which Claude's thinking blocks sit between tool calls, raises the caching cost of losing blocks on the Claude API. The general rule is that a cleared or dropped thinking block makes cached messages miss from that block on, while cached tools and the cached system prompt are kept. Since interleaved thinking puts blocks between tool calls, a strip or a drop can invalidate more of the prompt cache.